**Review checklist: sprint data and navigation in a Canopy build**

Use this list to compare an implementation of Canopy, a JIRA-like project management app, with its specification in `prompts/canopy/BUILD_PLAN.md` from Anthropic's archived repository anthropics/riv2025-long-horizon-coding-agent-demo.

**Sprint records**
- Status accepts only future, active or completed.
- A sprint can be saved without a goal, a start date or an end date, because all three are optional.
- The `velocity` number is calculated from completed story points.

**Sidebar**
- Planning lists Roadmap, Backlog and Active Sprints, and Board leads to the Kanban view.
- Reports offers Burndown Chart, Velocity Chart and Sprint Report.
- Project contains Project Settings, Components and Labels.
- The panel measures 240px open and 60px collapsed, where only icons remain.
- Both Cmd+[ and the hamburger icon toggle it, and the transition lasts 200ms.
- Icons are Lucide React, sized 20x20px.
- The active entry is shaded with #D4A373 at 20% opacity.

**Main content**
- The background is the warm off-white #FAF9F6 and the padding is 24px.
- Content is limited to 1400px and sits centered on large screens.

**Home and project switching**
- With no project selected, the home dashboard loads and shows recent projects, the user's assigned issues from every project, a recent activity feed and quick stats.
- An installation without projects displays a prominent "Create Project" call to action.
- The header's project selector can be filtered by search, puts recently viewed projects at the top, and responds to arrow keys and Enter.